**One hunch, one afternoon: I think a single per-call setting is slowing our Claude API requests. Must I work through a full latency optimization process first?**

No, your idea can go first, without the complete procedure. For a per-call setting, timing one request shape is the cheapest way to see the effect. Run the current setup and the changed one in the same run, on the same tasks, from the same client, because latency varies with traffic load and time of day. If the time is going somewhere that setting can't reach, a measured number is what demonstrates it. If the wait drops, remember that a timing says nothing about quality: the change still has to pass your project's quality eval before it counts as a win.